**Q: I'm new to Anthropic's Compliance API and have just been handed a key for it. Where does the key go when I ask for the list of Code Artifacts?**

Send it as a bearer token in the `Authorization` header, which means the header's value is the word `Bearer`, a space, and then the key. For `GET /v1/compliance/apps/code/artifacts` (List Code Artifacts), the header is `Authorization: Bearer $ANTHROPIC_COMPLIANCE_API_KEY`. Here `ANTHROPIC_COMPLIANCE_API_KEY` is an environment variable that holds your Compliance API key, and the shell substitutes its value when the command runs:

```bash
curl https://api.anthropic.com/v1/compliance/apps/code/artifacts \
    -H 'anthropic-version: 2026-10-21' \
    -H "Authorization: Bearer $ANTHROPIC_COMPLIANCE_API_KEY"
```

Set the variable before you run the command. The request also carries the `anthropic-version` header, shown here with the value `2026-10-21`.